A team on Claude Platform on AWS that wants the run history of its Managed Agents deployments does not send the request to `api.anthropic.com`. The hostname contains the AWS region, placed between `aws-external-anthropic.` and `.api.aws`. With the region stored in `AWS_REGION`, the GET request goes to this address:

```
https://aws-external-anthropic.$AWS_REGION.api.aws/v1/deployment_runs
```

That regional URL is how Claude Platform on AWS serves the beta List Deployment Runs endpoint.